**Citations in the Claude API**

Citations is a Claude API feature for requests that include source documents. With it, Claude can reference specific parts of the documents you provide and show users exactly where each piece of information in its answer comes from. Suppose you send a PDF about the planet Earth and ask how its atmosphere formed: the answer arrives with pointers to the passages of that PDF that support it, in addition to the explanation itself.